`form_input`, `scroll_to` and `execute_js` are web-specific actions in the browser tool of Anthropic's claude-quickstarts `browser-use-demo`. `form_input` sets a form element's value directly and requires ref and value, where a ref is the identifier of a page element. `scroll_to` scrolls an element into view and requires ref. `execute_js` runs JavaScript in the page context and requires text containing the JS code.